**Template Pattern**

The Template Pattern is one of two output patterns in `output-patterns.md`, a reference file of the skill-creator skill in Anthropic's anthropics/financial-services repository. It means placing a template for the output format inside a skill. The guidance reads: "Provide templates for output format. Match the level of strictness to your needs." Two levels are illustrated, a strict template for requirements like API responses or data formats and a flexible one for cases where adaptation is useful.